**My Claude Code task is already running in the cloud and I just realized Claude needs direction from me. Am I stuck waiting for the pull request?**

No. Use the "Open in CLI" option when you realize mid-task that you need to provide guidance. CLI stands for command-line interface. A cloud session is a Claude Code session that runs on cloud infrastructure with code from your GitHub repository, and it's designed for work that proceeds without your active supervision, so "Open in CLI" is the option to reach for when a task turns out to need your input. If you can tell before starting that you'll be steering often, consider a local session in Claude Desktop, your terminal, or your IDE.